**First time using Claude Tag's `basic` auth type. Our service account has a really long generated password, about 2,000 characters. Will it be accepted?**

A 2,000-character ASCII password fits. In the Claude Tag API (beta, Claude Enterprise organizations only), a `basic` Bundle credential allows a `password` of up to 8,192 bytes, and its `username` must be 1–512 bytes. The limits are counted in bytes, so characters that take more than one byte use up the allowance faster.

If either value falls outside its range, including a zero-length username, the request returns `400` with no error code. When you rotate the secret later, send both `username` and `password` in `auth`, along with the `type`, under the same limits.